**Q: Valid tokens get through my MCP server fine, so I consider auth tested. Anything else before agents from our self-hosted Claude Managed Agents deployment start using it?**

A successful call says nothing about rejection, so run two negative tests. Take a working access token, the kind issued in exchange for a workload authorization grant, swap two letters near its end, and send it to the MCP server. Next, send a valid token that was issued for another audience. Each request must get `401`. If either one is accepted, the server isn't properly verifying or introspecting tokens, and it must check issuer, expiry, scope, and audience before acting on a request.